The basic TypeScript streaming loop for Claude Managed Agents custom tools is a single `for await` over `client.beta.sessions.events.stream(session.id)` that answers tool calls with `events.send`. It contains no recovery logic. A dropped stream is not handled, and neither is a restart. An error in the tool stops the loop, and so does a failed `events.send`. The Managed Agents reference custom tool loop handles all four failures. One caveat comes with it: a tool that was running when the process died runs again, so tools should be safe to repeat.